**Keeping incoming email out of the system role**

An inbox assistant already forwards what its user types mid-task through system messages. Reusing that path for newly fetched emails and attachments looks like a tidy shortcut.

It is the wrong channel. In the Claude Messages API, a mid-conversation system message (a `"role": "system"` entry in `messages`, on supported models such as `claude-opus-5-6`) is treated as coming from the application operator and outranks user messages in a conflict. It should relay input only from the conversation's own end user. Tool output, retrieved documents and other third-party content, including mail written by outsiders, stay in `tool_result` blocks:

```json
{
  "role": "user",
  "content": [
    { "type": "tool_result", "tool_use_id": "toolu_01", "content": "From: vendor. Subject: Invoice for March." }
  ]
}
```

If the user types something meanwhile, a system message after this turn can relay it. On Claude Sonnet 5.5 and Claude Haiku 5.5, add those words as a `text` block after the last `tool_result` instead.